Developers who want fast mode with Claude Opus 5.6 can get it on Claude Models on Google Cloud, in both the Google managed and the Anthropic managed offerings. Confirming availability belongs before the model ID changes, because asking Claude Opus 5.6 for fast mode where the request can't have it produces an error. The setting that triggers that error is `speed: "fast"`.